Handling one event can cost an agent seconds to minutes of LLM inference, which dwarfs the rate at which typical upstream systems produce events. An MCP event pipeline is thus limited on the consuming side and not the producing side. That observation explains an omission in SEP-3415 (created 2026-10-05), the Events extension for the Model Context Protocol: the revision defines no flow control in the protocol, meaning no backpressure scheme based on credits or tokens.